Priority Tier capacity on the Claude API has two measures: input tokens per minute and output tokens per minute. It comes from an existing capacity commitment, which is no longer sold, under the legacy service tiers feature. While handling a request, Anthropic looks at whether the organization has sufficient capacity in these measures. If so, the request is assigned to Priority Tier and prioritized over other requests. If not, it proceeds at standard tier, with best-effort availability.